**Q: I'm writing a log line for each service account we remove from a Claude API workspace. Am I right that the two IDs in the removal response are simply the ones I sent in the request?**

You are. In the `ServiceAccountRemoveResponse` object, both ID fields hold the values named in the delete request. The `service_account_id` field is the tagged service account ID, in the form `svac_...`, and the `workspace_id` field is the tagged workspace ID, in the form `wrkspc_...`. Both are strings. They match the two path parameters of the Delete Service Account Workspace Member endpoint:

```
DELETE /v1/organizations/workspaces/{workspace_id}/service_accounts/{service_account_id}
```

The object's remaining field is `type`, whose value is `"service_account_workspace_member_deleted"`.